**Q: I assume my agent can't do anything at all with the AWS MCP Server until it authenticates with AWS credentials. Correct?**

No, some capabilities work without authentication. The AWS MCP Server, listed as "AWS MCP" in the Claude marketplace, is a managed server that gives agents access to AWS through MCP (Model Context Protocol). It lets agents search AWS documentation and retrieve service information with no authentication.

Three other capabilities do require it: executing AWS API calls, running Python scripts in a sandboxed environment, and following curated skills. For those, the agent authenticates through your existing IAM credentials. An unauthenticated agent can therefore look up what the documentation says about a service, but it has to authenticate before executing an API call.